# Worked example: adapting the Docker sandbox demo to a team project

A developer copies the self-hosted Docker demo from Anthropic's claude-quickstarts repository (`managed-agents/self-hosted-sandboxes/docker`) into her team's project. The design stays the same: a host runs `ant beta:worker poll` against a self-hosted environment, and its `--on-work` script starts a short-lived container, with `ant beta:worker run` as entrypoint, for every session claimed.

She first confirms the requirements: Docker, `jq` and version 2.0 or later of the `ant` CLI, installed with `brew install anthropics/tap/ant`. She exports `ANTHROPIC_API_KEY` in her shell, though a single `ant auth login` would serve equally.

Her agent needs a utility that the image lacks. The demo's `Dockerfile` supplies `debian:12-slim`, `rg`, `git`, `curl`, `jq` and the `ant` CLI (pinned by `ARG ANT_VERSION`, fetched for the image's architecture), with `ENTRYPOINT ant beta:worker run`, so she adds the utility there.

After setup she commits `claude-lock.json`, as the demo's README advises for one's own project. The quickstarts repository itself ignores the file because each reader creates separate resources. When she later rewrites the system prompt and reruns `ant apply`, the lockfile ties the file to the existing agent, and a new version of that agent is published.

A colleague on another machine has the same lockfile, so he can look up the IDs by declaring file and start a session:

```sh
agent=$(jq -r '.resources["./agents/sandbox-demo.md"].id' claude-lock.json)
environment=$(jq -r '.resources["./environments/self-hosted.yaml"].id' claude-lock.json)
ant beta:sessions create --agent "$agent" --environment-id "$environment" \
  --initial-event '{type: user.message, content: [{type: text, text: "Which tools do you have? Try each one."}]}'
```